Three data retention arrangements determine the next step for an organization adopting Claude Opus 5.6, which requires 30-day retention unless the organization is eligible for zero data retention (ZDR). Under standard data retention, nothing changes. Under Enterprise Frontier Safeguards ZDR, the model can be used. Under Legacy ZDR, the name for any other ZDR arrangement, the organization checks whether it can use the model before moving traffic. Some Legacy ZDR organizations can't, while others first need approval or have terms to accept.